**So OAuth sign-in for the `ant` CLI is off the table on a headless remote machine, right? There's nothing there to open a login page.**

It still works. `ant`, the command-line client for the Claude API, has a flag for remote hosts that have no browser:

```sh
ant auth login --no-browser
```

With `--no-browser`, the CLI prints the authorize URL where it would normally launch a browser. Open that URL somewhere that does have one, finish signing in, and enter the resulting code back in the terminal, where `ant` accepts it. This is still the interactive login, which is meant for development. If the remote host runs an unattended workload, such as a server or a CI job, use Workload Identity Federation.